The `claude` command starts Claude Code, Anthropic's terminal-based coding assistant, once it has been installed. On the first run, Claude Code prompts the user to log in to their Anthropic account.

```
claude
```

Running this command and logging in is the second of the two setup steps. The first step is installing Claude Code by following Step 1 of the Claude Code quickstart.